A case that hit harness failures on Monday and Tuesday and then succeeded on Wednesday's resume leaves three records in a Claude app eval. Wednesday's row in `results.jsonl` takes precedence for that `(case, rep)`, the case and repetition pair. The two earlier attempts each remain as a separate line, with `model` and `usage` included where the call completed. Those lines live in the errors sidecar, which resumes only ever add to.